**Ending a turn or messaging the user from an Agent SDK hook**

A Claude Agent SDK hook can end the current turn, show the user a message, or both, through values placed at the top level of its return object, outside `hookSpecificOutput`. Any event accepts them, with the caveat that certain events drop them or send them somewhere else. In TypeScript:

```typescript
const endTurn: HookCallback = async (input, toolUseID, { signal }) => {
  return { systemMessage: "Turn ended by hook.", continue: false };
};
```

The user-facing text goes in `systemMessage`, and the turn-ending `false` goes in `continue`, which Python spells `continue_`.